Type patterns in a C# loop over a Claude Managed Agents (beta) stream are applied one step below the object that the loop variable holds. To tell an agent message from a tool call, match on the event's inner value. To pull text out of that message, do the same for every content block and keep only the `BetaManagedAgentsTextBlock` items. The property that performs this step, for events from `stream.Enumerate()` and for blocks in `message.Content`, is `.Value`.

```csharp
await foreach (var e in stream.Enumerate())
{
    if (e.Value is BetaManagedAgentsAgentMessageEvent message)
    {
        var blocks = message.Content.Select(b => b.Value).OfType<BetaManagedAgentsTextBlock>();
        Console.WriteLine(string.Join("\n", blocks.Select(t => t.Text)));
    }
}
```